**Where the embeddings come from when Claude is the LLM**

Two models share the work in the Claude Cookbook's LlamaIndex routing example from March 1, 2024. Claude Opus 5.5 is the language model, while embeddings are handled by a separate HuggingFace model named `BAAI/bge-base-en-v1.5`. To load it in Python, the `RouterQueryEngine` notebook passes that name as `model_name` to `HuggingFaceEmbedding`, found in the `llama_index.embeddings.huggingface` module:

```python
from llama_index.embeddings.huggingface import HuggingFaceEmbedding

embed_model = HuggingFaceEmbedding(model_name="BAAI/bge-base-en-v1.5")
```